**`type`, `id` and `user_profile_id` on an external key**

In the example response of the Claude API's beta Get External Key endpoint, the top-level `type` field is `"external_key"`. The `id` field begins with the prefix `ekey_`, as in `ekey_01SDCCSbTxrXDpWc1phhtcfK`, and `user_profile_id` begins with `uprof_`. These three fields belong to the returned `BetaExternalKey` object, a CMEK external key config in the caller's organization.

```json
{
  "id": "ekey_01SDCCSbTxrXDpWc1phhtcfK",
  "type": "external_key",
  "user_profile_id": "uprof_01SDCCSbTxrXDpWc1phhtcfK"
}
```